# Code review: a Python client that adds refusal fallback

A pull request adds `BetaRefusalFallbackMiddleware` from the Claude Python SDK. This beta middleware retries a message that ends with `stop_reason: "refusal"` on the models in a fallback list. The team's list includes Claude Opus 4.8. The reviewer left four comments.

**State handling is correct.** Python creates the state object with `BetaFallbackState()` and passes it through a `with` block:

```python
state = BetaFallbackState()
with state:
    ...  # Create a Message call through the beta namespace
```

The team's TypeScript and Ruby services can't copy this pattern. TypeScript uses `betaRefusalFallbackMiddleware()` and puts `new BetaFallbackState()` in the `fallbackState` request option. Ruby uses `Anthropic::BetaRefusalFallbackMiddleware` and passes `Anthropic::BetaFallbackState.new` as `request_options: {fallback_state: state}`.

**Remove `fallbacks` from the request.** The request builder still sets the `fallbacks` parameter. With the middleware in place, the SDK raises an error for that request before anything is sent.

**Move the logging middleware.** The logger is registered ahead of the fallback middleware, so it never sees a retry. A retry travels only through middleware registered after the fallback middleware. The fallback middleware itself belongs on the client, where it receives the request before a cloud platform's client rewrites it.

**Make thinking explicit.** The request has no `thinking` field, so each retry takes the default of the fallback model. On Claude Opus 4.8 that default is no thinking. Since the team wants thinking on the retry, the request should include this field:

```json
{"thinking": {"type": "adaptive"}}
```